**Q: I assumed chat messages were the only thing my app could push to a Claude Managed Agents session. Is there more to it?**

There is. The `events` array of the Claude API's beta Send Events endpoint (`POST /v1/sessions/{session_id}/events`) takes seven kinds of event:

1. `user.message`: a message from the user.
2. `user.interrupt`: pauses the agent.
3. `user.tool_confirmation`: allows or denies a pending tool execution.
4. `user.custom_tool_result`: the result of a custom tool.
5. `user.define_outcome`: an outcome for the agent to work toward.
6. `user.tool_result`: the result of an agent-toolset tool, valid only on `self_hosted` environments.
7. A system message: privileged context, supported only on models that accept mid-conversation system messages and limited to one per request.

All seven travel through this same endpoint.